Five hours of work shrank to 10 minutes when one brand handed a review of 600 marketing assets to an AI agent, leaving its team to concentrate on strategy instead of manual review. Anthropic reports this outcome in its case study of Triple Whale, and the tool involved was Triple Whale's Creative Analysis agent, which is powered by Claude.